**What do I need to recheck in my cleanup job's delete logic before removing the Skills beta header?**

Both delete behaviors in the Claude Skills API reverse once `skills-2025-10-02` is gone.

| Action | With the header | Without it |
| --- | --- | --- |
| Delete a Skill | 400 error while any version exists | Removes the Skill and all its versions |
| Delete a Skill's only version | Allowed; the Skill is left with no versions | 400 error |

A job that removes versions one by one will now fail on the last one. Upload a replacement version first, or delete the whole Skill. More importantly, `DELETE /v1/skills/{skill_id}` no longer refuses when versions exist. If that refusal was your safeguard, add your own check.